**Four mistakes to avoid with a whole-application EFS user profile**

On Claude Platform, an application can use one approved user profile for Enterprise Frontier Safeguards (EFS) when the platform answers No to the question about its end users and holds the key and bucket. Each entry names a slip and its correction.

**1. Sending the ID on only some calls.** The profile's ID belongs on every request, in this header:

```
anthropic-user-profile-id: <user profile ID>
```

A background job that calls the Claude API needs the header as much as the main request path does.

**2. Using the right header in the wrong workspace.** The header is half of the instruction. The requests that carry it must be sent through the workspace with EFS on.

**3. Reusing the profile with a different key or bucket.** "Whole application" describes what the profile covers, but it comes with a limit: use the profile only with the key and bucket that you hold, the ones that qualified you for this path.

**4. Expecting the profile to identify customers.** Requests for customer A and customer B carry the same profile ID, so the profile can't separate them. Record your own ID for the customer next to each message ID in your logs.

A last check before launch covers the delivery side. After the profile is approved and ahead of real traffic, send test requests and confirm that new objects appear in your bucket.